Before drafting a project proposal, a research program manager needs to confirm that the tumor collections her scientists study are covered by the slide analysis they want to run in Claude. The Owkin connector gives Claude the features of Owkin's Pathology Explorer, an AI agent for H&E slides, on 26 TCGA cohorts: TCGA_ACC, TCGA_BLCA, TCGA_BRCA, TCGA_CESC, TCGA_CHOL, TCGA_COAD, TCGA_DLBC, TCGA_ESCA, TCGA_HNSC, TCGA_KICH, TCGA_KIRC, TCGA_KIRP, TCGA_LIHC, TCGA_LUAD, TCGA_LUSC, TCGA_MESO, TCGA_OV, TCGA_PAAD, TCGA_PRAD, TCGA_READ, TCGA_SARC, TCGA_STAD, TCGA_THCA, TCGA_THYM, TCGA_UCEC and TCGA_UCS. Her team works with TCGA_PAAD and TCGA_COAD, and both are on that list, so the scientists can name those cohorts in their prompts to Claude. The integration is for Research Use Only.